**Deciding whether to add Informatica Catalog Discovery to Claude**

The Claude marketplace on claude.com has a page for the Informatica Catalog Discovery plugin, with an "Add to Claude" link. Four questions help in deciding whether to follow that link.

*Does the plugin cover the catalog you care about?* Informatica Catalog Discovery is an MCP server that allows AI agents to discover and explore enterprise data assets in Cloud Data Governance and Catalog (CDGC). It fits when the assets that your agents need to find are in CDGC.

*Is its stated purpose your purpose?* The listing says that the server enables large language models (LLMs) to ground their responses in enterprise data context that is governed and accurate. Check whether that outcome is the one you want.

*Are two tools enough for the work?* The listing names `get_asset_details` and `search_assets` as the tools that the MCP server provides. Compare that pair with the tasks you expect your agents to carry out.

*Do you trust the developer?* The marketplace page carries this warning: "Only use plugins from developers you trust." It gives the reason as well. Anthropic does not control which tools developers make available, and it cannot verify that those tools will work as intended or that they won't change. The warning applies to the two tools named above, so the decision to add Informatica Catalog Discovery rests on your own trust in its developer.